The Zoom plugin's Video SDK Flutter skill relies on a Flutter reference that was discovered from docs links and crawled from `sdk/custom/flutter/index.html`. According to the skill's troubleshooting notes, the crawl completed with one page-level error among a very large set of pages. If a specific symbol cannot be found, the notes suggest a targeted recrawl of the missing pages. The plugin is partner-built and lives in Anthropic's knowledge-work-plugins repository.